**Guiding MCP clients through very large tool catalogs**

Servers that expose many tools, resources and other primitives need more options for guiding clients through them, a request the Model Context Protocol (MCP) maintainers hear repeatedly from the community. The intended response lets a client pick up tools and resources on demand rather than loading the whole catalog at the start. It would be an experimental, server-side mechanism whose relationship to the planned caching work is spelled out. The roadmap dated 2026-11-16 names it progressive discovery and assigns it to the Core Primitives Working Group, subject to change or deferral.